A solo game developer already pays for a Claude subscription and would like automated help on his repository without starting pay-per-token billing. The Claude Code GitHub Action supports this through the optional `claude_code_oauth_token` input, which authenticates with a Claude subscription.

He generates the OAuth token in his shell:

```bash
claude setup-token
```

Then he stores it as a GitHub Secret, never committing it to the repository, and references it in the workflow. This example assumes he named the secret `CLAUDE_CODE_OAUTH_TOKEN`:

```yaml
- uses: anthropics/claude-code-action@v1
  with:
    claude_code_oauth_token: ${{ secrets.CLAUDE_CODE_OAUTH_TOKEN }}
```

With this input set, `anthropic_api_key` isn't required, and runs use his subscription instead of API billing. The jobs still consume GitHub Actions minutes.